Events from September 2026 fall inside the best-covered period for Claude Opus 5.6 and Claude Sonnet 5.6, whose knowledge is most extensive and reliable through October 2026. For Claude Fable 5.1, Claude Fable 5.2 and Claude Haiku 5.5 that period ends earlier, in June 2026, so migrating from Fable 5.1 to Fable 5.2 does not extend it. The date in question is the reliable knowledge cutoff. Claude Fable 5.1 has the same month, June 2026, as its training data cutoff.